Sellers on a handmade-crafts marketplace use an assistant to manage listings. Clicking "Preview" pops up a second tab, and the developer's code then flags both tabs as current and announces the new one without adding it to the list under the same ID.

The browser use tool (`browser_toolset_20260801`) validates its `browser_state` block closely. A non-empty `tabs` list needs exactly one entry with `active: true`, no `tab_id` may repeat, and each `tab_opened` change must point to a `tab_id` present in `tabs`. Breaking these rules, or exceeding a field's limits, makes the Claude API return `invalid_request_error`. A valid block looks like this:

```json
{
  "type": "browser_state",
  "tabs": [
    { "tab_id": "tab-1", "title": "Listings", "url": "https://example.com/listings", "active": true },
    { "tab_id": "tab-2", "title": "Preview", "url": "https://example.com/preview" }
  ],
  "state_changes": [{ "type": "tab_opened", "tab_id": "tab-2" }]
}
```

The active flag goes on whichever tab the application's browser left active.